An engineer's list of expected certificate authorities (CAs), set by the Owner against **Certificates** on the tunnel's page, is how a Claude Enterprise MCP tunnel is checked after a token leak. The comparison is needed even when the leaked credential has been shut off, because a CA that its holder added remains active afterward. The credential able to leave such a CA behind is the setup token.